**Five citation shapes in a streamed Claude response**

An application that displays citations while streaming from the Claude Messages API has five location object types to support. Three are `CitationPageLocation`, `CitationCharLocation` and `CitationContentBlockLocation`. The two named for search results are `CitationsSearchResultLocation` and `CitationsWebSearchResultLocation`. Any one of them can show up as the value of `citation` in a delta whose type is `citations_delta`, delivered inside a `content_block_delta` event.